**Finding a channel's model, reply mode and guest policy**

To read values such as the model, instructions, reply mode or guest policy of a Slack channel set up for Claude Tag, look in one nested object of the Claude API response. In the example for the beta Get Slack Channel endpoint, `enabled` is `true`, `guest_policy` is `{"type": "allow"}` and `reply_mode` is `{"type": "automatic"}`, next to `environment_id`, `instructions` and `model`. All six of these sit under the `settings` key.